"Is the header misspelled?" asks the developer of a continuity checker for television writers. The tool sends several seasons of scripts to Claude Sonnet 4.5 in a single Claude API request, and since May 2026 requests above 200k tokens have been rejected. The header reads `context-1m-2025-08-07`, exactly as before.

The spelling is right. Anthropic retired the 1M token context window beta for Claude Sonnet 4.5 and Claude Sonnet 4 on April 30, 2026. From that date the header had no effect on those two models, and anything beyond the standard 200k-token context window returned an error.

The migration targets were Claude Sonnet 4.6 and Claude Opus 4.6. Both included the 1M context window at standard pricing, with no beta header required. The developer switches the checker to one of them and deletes the `context-1m-2025-08-07` header from the request code.